# Fact sheet: adaptive thinking eligibility and model coverage

**What it is.** A Claude Platform feature in which the model determines, separately for each request, whether to think and how much.

**Data handling.**

| Program | Status of adaptive thinking |
| --- | --- |
| Zero data retention | Eligible, with restrictions that apply to Covered Models |
| HIPAA readiness | Eligible |

The applicable endpoint is `/v1/messages`.

**Reach.** Only select models have the feature, and the selection depends on the platform. Confirm your exact model version against the platform that you call.

**Claude API coverage.** Eighteen models are supported, in the Messages API and in Managed Agents alike.

| Family | Versions | Count |
| --- | --- | --- |
| Claude Opus | 4.6, 4.7, 4.8, 5, 5.5, 5.6 | 6 |
| Claude Sonnet | 4.6, 5, 5.5, 5.6 | 4 |
| Claude Mythos | Preview, 5, 5.1, 5.2 | 4 |
| Claude Fable | 5, 5.1, 5.2 | 3 |
| Claude Haiku | 5.5 | 1 |

**Claude Mythos on selected platforms.** Coverage of this family is uneven, so it gets its own grid.

| Platform | Mythos 5.2 | Mythos 5.1 | Mythos 5 | Mythos Preview |
| --- | --- | --- | --- | --- |
| Claude API | Listed | Listed | Listed | Listed |
| Claude Models on Google Cloud (Anthropic managed) | Listed | Listed | Listed | Not listed |
| Amazon Bedrock (bedrock-runtime) | Listed | Listed | Not listed | Not listed |
| Amazon Bedrock | Not listed | Listed | Listed | Not listed |
| Claude Platform on AWS | Not listed | Not listed | Not listed | Not listed |

Claude Mythos 5.1 is the one version that both Bedrock routes share. Among these five platforms, Claude Mythos Preview appears on the Claude API alone.